Interleaved thinking, Claude's reasoning between tool calls, is available or in beta on select models rather than on every model. For data handling, it is eligible for zero data retention, with restrictions that apply to Covered Models, and it is eligible for HIPAA readiness. The applicable endpoint is `/v1/messages`. The models with beta status are Claude Opus 4.5 and Claude Haiku 4.5.